A colleague sent Kenji, a medicinal chemist, a single line of text encoding a molecule's structure, with no name attached. He wants to know what the molecule is called, whether it is an approved drug, and what its properties are.

With the ChEMBL connector enabled in Claude, the `compound_search` tool handles this. It finds molecules in the ChEMBL database in three ways: by name, by ChEMBL ID, or by chemical structure written as SMILES, a text notation for molecules such as `CC(=O)Oc1ccccc1C(=O)O`. Kenji pastes the string into Claude and asks what compound it describes. The tool returns data that includes molecular properties, synonyms, approval status, and ATC classifications, which are codes that group drugs by therapeutic class. A drug name or ChEMBL ID would have worked as the starting point too.